`patchJsMedia`, `leaveOnPageUnload`, `enableHD` and `enableFullHD` are the media options of `client.init()` in Zoom Meeting SDK Web Component View, and all four are booleans. As documented in the partner-built Zoom plugin's Component View skill, `patchJsMedia` auto-applies media fixes (default `false`), `leaveOnPageUnload` cleans up on page unload (default `false`), `enableHD` enables 720p video (default `true`) and `enableFullHD` enables 1080p video (default `false`).

```javascript
await client.init({
  zoomAppRoot: meetingSDKElement,
  patchJsMedia: true,
  leaveOnPageUnload: true,
});
```